**Code review: attachment handling on the Claude Files API (C#)**

The change under review uploads a PDF with the Anthropic C# SDK. This is the submitted code:

```csharp
FileMetadata meta = await client.Files.Upload(new FileUploadParams
{
    File = File.OpenRead("doc.pdf"),
    ExpiresInSeconds = 600,
});
```

**Comment 1, on `File`.** Passing the stream directly is valid, since `BinaryContent`, the SDK's type for upload data, converts implicitly from a `Stream`, as it also does from a `byte[]`. This code never states a file name or content type, though. Building the `BinaryContent` by hand with `Stream`, `FileName` and `ContentType` sets both.

**Comment 2, on `ExpiresInSeconds`.** The value 600 is out of range. Expiry must be a whole number between 3,600 seconds (1 hour) and 7,776,000 seconds (90 days), measured from the moment of upload.

**Comment 3, on the pull request description.** It says that the expiry "makes sure the file is deleted." Please remove that wording, because Files API expiry is not a guaranteed-deletion control.

**Comment 4, on dependencies.** The Files API is no longer in beta, and calling `client.Files` without a beta header needs SDK 12.41.0 or newer. Confirm the project's version.

Suggested revision:

```csharp
FileMetadata meta = await client.Files.Upload(new FileUploadParams
{
    File = new BinaryContent
    {
        Stream = File.OpenRead("doc.pdf"),
        FileName = "doc.pdf",
        ContentType = new("application/pdf"),
    },
    ExpiresInSeconds = 3600,
});
```

The returned `FileMetadata` exposes the new file's identifier as `meta.ID`.